Contempt, privilege waiver and sanctions are the three consequences that a non-lawyer is warned about before answering a subpoena with Anthropic's claude-for-legal litigation-legal plugin. Each is tied to a particular mistake: a missed deadline risks contempt, producing too much waives privilege, and producing too little risks sanctions. The warning comes from the hand-off step of the subpoena-triage skill.